**Q: I'm new to this and would love for Claude to look at a spreadsheet a coworker emailed me. What do I have to set up before that works?**

Go to the Connectors page in Claude and connect Gmail, then ask Claude about the attachment. The Gmail connector lets Claude download a file attached to one of your emails, such as a PDF or Office file, and read or work with it.

If you're doing this in chat, check one more thing: code execution and file creation need to be turned on. On a Team or Enterprise plan, an Owner or Primary Owner must also have enabled the Gmail connector beforehand. Some organizations don't have attachment opening available, including those that block reading email or set it to need approval.